An advertising agency's copy agent on Claude Sonnet 5.6 loads a client's brand guide once, then runs dozens of product lookups. Old results are removed automatically, and the brand guide goes with them. The developer's patch is to paste the guide in again every so often.

Tool result clearing, a beta context editing strategy (`context-management-2025-06-27`), has an option for this. `exclude_tools` lists tools whose results are never cleared. In Python:

```python
context_management={
    "edits": [
        {
            "type": "clear_tool_uses_20250919",
            "exclude_tools": ["get_brand_guide"],
        }
    ]
},
```

Java and PHP name the option `excludeTools`, while C# and Go use `ExcludeTools`.

Product lookups are still cleared as before, and the guide stays visible to Claude. Protection has a cost: results from a listed tool keep taking up context. The agency should list a tool when Claude loses something it needs from that tool's results.